**Why activity events from last week may not exist**

An administrator looking for past activity events on Claude Models on Google Cloud (Anthropic managed) won't find any from a period when the Compliance API was switched off. Nothing was recorded then, and there is no way to get those events back. The setting belongs to the Anthropic organization that account setup creates for the Google Cloud project. It is changed in the Claude Console: visit `platform.claude.com/data-controls/compliance` and use the toggle labeled **Compliance API**.